**Pre-launch checklist for an agent built on the sample async tool loop**

Use this list before shipping a Python agent that grew out of the sample loop based on the docs tutorial "Build an async tool loop". The loop uses async tools on the Claude Messages API: a slow call gets an immediate `tool_result` with `status: "running"`, and the outcome follows later.

- [ ] **Each omission was reviewed.** For brevity, the sample has no progress updates, no user messages after the opening one, no handling of failed requests beyond the SDK's retries, no cases for server tools, the MCP connector or programmatic tool calling, and no `thinking` or `fallbacks` parameters. Note which ones the product needs.
- [ ] **The tool list was checked.** If requests include server tools, the MCP connector or programmatic tool calling alongside async tools, the extra cases for requests with server tools have been added.
- [ ] **The retry window is understood.** `anthropic.Anthropic(max_retries=10)` usually buys less than a minute, or more when the API says how long to wait. After a final failure, or an error that the SDK doesn't retry, the loop exits and its `finally` block stops whatever is running.
- [ ] **Long jobs survive, if they must.** Where work has to outlast those retries, the code catches overload and connection errors and resends the request while calls are running, with a delay and a limit. A retry loop around the SDK is usually discouraged; keeping running work alive is what justifies this one.
- [ ] **History is unfiltered.** Responses can contain thinking blocks, so each response's whole `content` goes into `messages`, as in the sample.